After each deploy of a wine club's pairing assistant, a teammate downloads the changed lockfile from the runner and commits it herself. The GitHub Actions job that runs `ant apply` (CLI 1.30.0 or later, syncing Claude API resources from files) can save `claude-lock.json`, its record of resource IDs, in a closing step:

```yaml
- name: Commit the lockfile
  if: always()
  run: |
    git diff --quiet claude-lock.json && exit 0
    git config user.name "github-actions[bot]"
    git config user.email "github-actions[bot]@users.noreply.github.com"
    git commit -am "Update claude-lock.json [skip ci]"
    git pull --rebase
    git push
```

`if: always()` covers failed applies, which still record what they created. The first line exits early when the file is unchanged. `git pull --rebase` is there because other commits can reach `main` while the apply is running, and a plain push would be rejected in that case. The step works only if Git already tracks the lockfile.